Between the moment a tool function finishes and the moment Claude reads its output, an agent can do two useful things. It can examine the result, so a failed `get_weather` call leads to an early stop or custom handling. It can also alter the result, reshaping the output or adding `cache_control` so prompt caching applies. Neither requires leaving the Claude SDK tool runner (beta), which runs the tool loop for you: result modification is one of its hooks, and inspection goes through `generate_tool_call_response()` / `generateToolResponse()`.